"Agent toolset" is the name Claude Managed Agents gives its eight built-in tools: `bash`, `read`, `write`, `edit`, `glob`, `grep`, `web_fetch` and `web_search`. Claude uses them autonomously within a session. The toolset is a beta feature no matter which model the agent runs, so requests that use it need the beta header `managed-agents-2026-04-01`. Beta headers are the Claude Platform mechanism for reaching features before they join the standard API. On Amazon Bedrock, the two web tools are not available.